Owners learn to stop reading a report that invents three urgent actions every week. To avoid that outcome, Claude is instructed to let a quiet month sound quiet and not to create drama where none exists. "Nothing urgent this week" is an acceptable entry in the action list when the honest answer is "steady". Both the instruction and its rationale are in the output template for growth-pulse, a skill in the Small Business plugin by Anthropic.